**Hi! Users keep editing the tags on their claude.ai chats, and my copy of the data goes stale. What should I be watching to catch those edits?**

Watch the Activity Feed of the Compliance API (Claude Enterprise) for the `claude_chat_tags_updated` activity. If your copy refreshes only chats whose `updated_at` has moved, that explains the stale rows: changing a tag might leave the chat's `updated_at` untouched, so such an export can skip the change.

The activity has a gap to plan for. Moving a chat into or out of a project doesn't record it, even though the move affects what you read: the chat's `tags` object is `{}` while the chat is in a project and holds the chat's own tags again after it leaves.